# A handoff between an operator and an Owner: getting a CA onto an MCP tunnel

Two people take part in this Claude Enterprise example. Dana operates an MCP tunnel that uses the organization's own certificates, and Ravi is an Owner in claude.ai. A Primary Owner could do his part too.

**Dana prepares.** She wants to deploy a server certificate from her certificate authority (CA), but requests would fail unless that CA is active on the tunnel, so the CA goes on first. She confirms the three prerequisites: OpenSSL 3, an Owner, and a `ca.crt` from a CA that is dedicated to the tunnel and meets the CA certificate requirements. In the directory with `ca.crt`, she prints its SHA-256 fingerprint:

```bash
openssl x509 -in ca.crt -noout -fingerprint -sha256 | cut -d= -f2 | tr -d : | tr A-F a-f
```

**Dana sends one file.** Ravi receives `ca.crt`. The CA key stays secret.

**Ravi adds it.** He goes to **Organization settings > Tunnels** (https://claude.ai/admin-settings/tunnels), opens the page for this tunnel, and adds the file with **Add certificate**.

**They compare.** Ravi copies the full fingerprint from the row that he just added, and Dana checks it against her output. The values match. Had they differed, Ravi would have revoked that one row and added the file again. He wouldn't touch other rows, since revoking a CA that is in use makes requests fail.

**Dana waits.** A new CA can take time to apply, so she lets 1 minute pass before she continues with the deployment.